A new hire clones the repository for a library's book-recommendation kiosk and finds an old key pasted into the line that creates the Anthropic SDK client. Running the app gives 401 Unauthorized, and she wants a working setup without editing secrets into the code.

A Claude API 401 `authentication_error` has two standard fixes. The first is to set the environment variable with a valid key:

```bash
export ANTHROPIC_API_KEY="<your key>"
```

The second is to sign in with the `ant` CLI and leave the SDK client constructor empty:

```bash
ant auth login
```

For the login route, she removes the pasted key so that the constructor receives no arguments. One trap affects the environment: if `ANTHROPIC_API_KEY` and `ANTHROPIC_AUTH_TOKEN` are both set, the key wins over the token, so she should unset the one she doesn't mean to use.